# Reference Card: Terminal Input and Feedback in Claude Code 2.1.217 and 2.1.218

**Emoji shortcodes.** Added in Claude Code 2.1.217 (July 21, 2026). A shortcode is an emoji name written between colons. Typing `:heart:` in the prompt input inserted ❤️, while a partial entry such as `:hea` brought up suggestions. The `emojiCompletionEnabled` setting disabled the feature.

**Spoken deletions.** Added in Claude Code 2.1.218 (July 22, 2026), for sessions in `--ax-screen-reader` mode:

```bash
claude --ax-screen-reader
```

In this mode, the screen reader announced the text that a word or line deletion had removed. Five shortcuts were covered: `Option+Delete`, `Ctrl+W`, `Cmd+Backspace`, `Ctrl+U` and `Ctrl+K`.

**PR badge links.** Improved in 2.1.217. The pull request badge in the footer became a clickable hyperlink even where Claude Code could not detect whether the terminal supported links, as could happen over ssh or in tmux. The opt-out was an environment variable:

```bash
FORCE_HYPERLINK=0 claude
```

**Transcript warnings.** Added in 2.1.217. Transcripts could previously be lost with no notice. This version warned in two cases. The first was failing transcript writes, with a full disk as one example. The second was session saving being off because of an inherited environment variable.

| Feature | Control |
|---|---|
| Emoji autocomplete | `emojiCompletionEnabled` |
| Deletion announcements | `--ax-screen-reader` |
| Footer PR hyperlinks | `FORCE_HYPERLINK=0` to opt out |